**The analyzer's contract: inputs, output and evidence**

In an eval hill-climbing loop for a Claude-powered app, the analyzer is a fresh subagent that studies train-split failures and proposes the next change. Its job can be stated as a contract with three parts.

**What it receives.** The prompt carries the current artifact (the system prompt, skill file or whatever is being iterated on), the train rows of `results.jsonl` including every case's full `grade` dict, and the transcripts for those rows. It also declares the target metric and its direction (higher or lower is better), the guardrail metrics that may not regress, the off-limits list, and the noise floor, meaning the chance variation in that metric.

**What it returns.** The analyzer locates the worst cases on the target metric, reads a couple of the best for contrast, and names the one behavior that most often costs the metric. It then offers one concrete change as a unified diff, with every hunk serving that behavior. When even a complete fix would fall inside the noise floor, it reports that and proposes nothing.

**How it proves the claim.** Each cited trace comes with verbatim quoted lines and a path. A deep link is added only if the full viewer built `report.html`:

```
<vN>/traces/<case_id>_rep<k>.json
report.html#tab=transcript&ex=<case_id>&cmp=<vN>&rrep=<k>
```

The link opens that exact rep, one repeated run of the case.

**What it never touches.** Test cases stay out of the proposal. Focus cases chosen from `trajectory/scores.tsv` come from train rows only, since movement in test rows would carry held-out signal into the change.